During a release, Darnell watches a rollout from Claude Code and notices that his five-minute checks creep slightly earlier each time. He started them like this:

```text
/loop 5m check the deploy
```

The `/loop` skill runs a prompt on repeat while the session stays open, and `/loop 5m` creates a session-scoped task with the cron expression `*/5 * * * *`. Other recurring tasks start late because of jitter, the delay Claude Code adds to spread out API calls. A task written `*/5 * * * *` isn't delayed. Each run starts 4 minutes 45 seconds after the previous one.

The 15-second head start has a reason: a run exactly five minutes after the last would begin after a five-minute prompt cache had expired. Darnell's drift is expected behavior and needs no fix.